**Triggering tests and functional tests for Claude Skills**

Triggering tests and functional tests are two kinds of deeper validation suggested in Anthropic's guide to creating Skills, the custom instructions that extend Claude. Triggering tests check that a skill activates on both explicit requests ("use the financial datapack skill to analyze this company") and natural ones ("help me understand this company's financials"), and that it stays inactive when irrelevant. Functional tests cover output consistency across multiple runs, usability for someone unfamiliar with the domain, and documentation accuracy, meaning whether the examples match actual behavior.